The proposed-edit diff in the Claude Code VS Code extension opens in the editor when Claude asks permission to edit a text file, as it does in the **Manual** permission mode. You finish in the chat panel: **Yes** applies the edit with your adjustments, and **No** rejects it. Leave the diff open and unsaved until you have clicked one of them. Saving the diff can accept the edit by accident, and closing it might lose your adjustments or reject the edit.